**Preparing a Google Cloud project for a self-hosted Managed Agents server**

Enable the `aiplatform.googleapis.com` API and your Claude models in the project before a self-hosted Claude Managed Agents server calls Claude Models on Google Cloud (Google managed) with `inference.provider: vertex`. Grant `roles/aiplatform.user` on that project to the identity that the server acts as. This identity is either the service account attached by Compute Engine, Cloud Run, or GKE, or the one in the file named by `GOOGLE_APPLICATION_CREDENTIALS`. Both routes are forms of Google Application Default Credentials.